Rosa maintains Claude Desktop for an engineering firm, and a ticket asks her to have Auto mode's checks done on the server side. Half of her laptops are enrolled in device management (MDM), and the rest read a local JSON file, so she needs the setting's name in both forms.

Claude Desktop v4.16336.0, released on 2026-11-03, added a boolean managed configuration key for this, described as "Server-side Auto mode checks". For plist or registry deployment through MDM, the key is `inferenceGatewayAutoModeServerChecks`. For a local file or a bootstrap remote configuration, the name is shorter and sits under `inference`:

```json
{
  "inference": {
    "autoModeServerChecks": true
  }
}
```

Rosa puts the long name in her MDM profile and the nested form, `autoModeServerChecks`, in the JSON file.